**Worked example: writing one finding in a session-report page**

The session-report skill in Anthropic's `claude-plugins-official` repository has Claude build an HTML report of Claude Code usage from an analyzer's JSON output. One block of the report's template, marked `<!-- AGENT: anomalies -->`, is to receive 3–5 findings of one line each.

Claude begins by searching the data for the patterns that the skill names: a project or skill taking a disproportionate share, a cache-hit rate under 85%, one prompt above 2% of total tokens, subagent types averaging over 1M tokens per call, and cache breaks clustering.

The skill's own example concerns a project with a large share, `cc-monitor`. Figures are given as a percentage of total tokens wherever possible, and the total is defined as:

```
overall.input_tokens.total + overall.output_tokens
```

The example line shows the exact markup that findings follow:

```html
<div class="take bad"><div class="fig">41.2%</div><div class="txt"><b>cc-monitor</b> consumed 41% of the week across just 3 sessions</div></div>
```

Each piece follows a rule. The `.fig` element holds one short number, here `41.2%`; a count or a multiplier such as `12×` is also allowed. The `.txt` element holds a single plain-English sentence that names the project, skill or prompt, and the subject is wrapped in `<b>`, as `cc-monitor` is.

The outer class sets the tone. This line uses `.take bad`, which marks waste or anomalies and appears in red. A healthy signal would use `.take good`, shown in green, and a neutral fact would use `.take info`, shown in blue.